**Q: Span export from Claude Platform on AWS worked for weeks behind our IP allowlist. A colleague says that's fragile. Why?**

Your colleague is right. On Claude Platform on AWS, the IP addresses that OpenTelemetry deliveries come from can change, so an allowlist built from the addresses you've observed can start blocking spans. Authenticate deliveries with a request header instead. You set headers on the destination, the configuration that holds your OTLP endpoint and its credentials, for example:

```python
headers={"authorization": "Bearer YOUR_OBSERVABILITY_API_KEY"}
```

Then have the endpoint validate that value on each request. A blocked destination has a further risk: if all of its deliveries fail for 24 hours, the API disables it and drops its spans while it stays disabled.